**Q: Claude asked whether it could save my client's portfolio to our analytics platform before running risk numbers. What happens to the review if I say no?**

The review carries on without the analytics. In the portfolio-rebalance-review skill of Anthropic's Claude for Financial Advisors plugin, the analytics pass (the platform's risk and stress-test analytics) runs only when two conditions hold: the platform is connected, and the advisor agrees to the portfolio save those analytics need. Claude is told to ask for that agreement plainly, once per conversation, before the first save. If you decline, nothing is saved, and the closing message explains why the analytics are missing. If you agree, every save that actually happened is named in the closing message so you can find it later.